HIPAA readiness stands on its own for Claude API customers that work with protected health information (PHI), meaning individually identifiable health information. Anthropic offers three data handling arrangements for the Claude API: legacy zero data retention (Legacy ZDR), HIPAA readiness, and Enterprise Frontier Safeguards (EFS ZDR, in beta). Of these, HIPAA readiness is the one to use when an organization handles PHI, and the organization does not also need ZDR. The feature eligibility table shows which API features each arrangement covers.